**Red flags and recommendations from Claude**

Claude can accompany a vendor comparison spreadsheet with a list of red flags found in the proposals. In Claude Academy's payroll example, it flagged WorkForce Central's 24-month contract with 90-day cancellation notice, TeamSync HR's $500 implementation fee buried on page 8, and PayFlow Pro's requirement of 5+ employees for benefits admin. Claude can also recommend which vendor suits which priority. There it pointed to PayFlow Pro for flexibility, since that contract ran month-to-month.